Claude Tag, which places Claude in a team's Slack workspace as a member, responds to tags. The condition is that Claude must first be added to the channel, and that step can be done by you, by a teammate or by an admin. From then on, tagging Claude in that channel produces a reply from Claude in the same thread.